A data engineering team runs an agent that cleans up broken pipelines, working through many tool calls on its own. It was built on Claude Opus 4.7, and the developer handling the upgrade to Claude Opus 5.6 wants to know whether anything is worth adopting for long, multistep jobs beyond the fixes that prevent errors.

Task budgets are the feature to try. They are in beta, and the Claude Opus 5.6 migration checklist suggests them for agentic work, which describes this pipeline agent.

The suggestion is listed for Messages API code moving from Claude Opus 4.8, Opus 4.7, Opus 4.6, Opus 4.5 or Opus 4.1. Task budgets are a separate item from thinking budgets: code coming from Claude Opus 4.6, Opus 4.5 or Opus 4.1 has to replace thinking budgets with an effort level, since Claude Opus 5.6 rejects them.